A memory store directory on a self-hosted Claude Managed Agents (beta) host may be live or abandoned. It is live if a worker still runs a session that uses the path; do not remove it, because the worker cleans it up when done with the session. It is abandoned if a previous worker was killed before teardown; remove it, accepting that edits not yet synced are gone. In either case, a worker trying to mount there logs `something already exists at the memory store's path` and names the directory.